Testing and publishing, for an app built on Linked billing in Claude Platform OAuth, covers a short list of tasks. The developer can add test users to the app and can publish it. Changing the app and deleting it are available too. All of this falls under the beta: Claude Platform OAuth is a Beta Service, which is prerelease software, so endpoints, parameters, and behavior can change, and the service might not be suitable for use in production.